A developer of a chat application wrote a shortcut: any resource whose address starts with `skill://` is treated as a set of agent instructions. A reviewer flags the line and asks what establishes that the server really publishes such a thing.

The reviewer is right under SEP-2640, the Model Context Protocol (MCP) Skills Extension (created 2026-04-23, status Final). A host (the application that loads skills) MUST NOT conclude that a resource is a skill merely because of its URI scheme, `skill://` included. A skill is a directory with a `SKILL.md`, and a host learns of one in two ways:

1. From a `skills/list` entry, the authoritative record of the skills a server publishes.
2. From an explicit reference in the server's `instructions` field, another skill, or the user's input, confirmed with `skills/get`. The server answers for a skill it serves and errors otherwise.

The prefix test should be replaced with these checks.